The CorralData connector for Claude provides seven tools for exploring schemas and tables on the CorralData AI analytics platform:

- `search_tables`
- `list_tables`
- `list_schemas`
- `describe_table`
- `describe_tables`
- `get_relationships`
- `get_column_values`

The Claude marketplace listing names `describe_table` and `describe_tables` as two separate tools, one singular and one plural.